**Shell command sandbox** is a Claude for Government setting that turns Claude Code's sandbox on or off, with a default of **Left to the device**. **On** takes effect in the command-line tool on macOS, Linux, and WSL devices that can run the sandbox. It holds sandboxed shell commands to **Allowed network hosts**, the list of hostnames that tools may reach. On a device that cannot run the sandbox, shell commands can run outside it. During Claude Code's early access, the setting appears once the agency has access.